Cutting a Claude Platform usage or cost report down to one cost code means filtering on a project tag's key and value. In the Usage and Cost Analytics API (beta, `analytics-usage-cost-2026-08-24`), the URL form for key `cost_code` and value `CC-4410` is:

```
tags[claude_project][cost_code][]=CC-4410
```

Only the key and the value are replaced; the `claude_project` segment is fixed. Both pieces are part of the URL and may show up in request logs, whether the request is handwritten or built by the SDK or the `ant` CLI.